**Q: Some `tool_name` values in our Claude role permissions look like a few readable letters followed by a long hex string. Can I decode them back to the real tool name?**

You can't. In the Claude API's List RBAC Role Permissions response (`GET /v1/organizations/rbac_roles/{rbac_role_id}/permissions`), the `tool_name` of a `connector_tool` resource is normally the published name of the connector tool. When that name contains characters outside `[a-zA-Z0-9_-]`, or collides with a reserved form, the server encodes it as `{prefix}_{32-hex}`: a shortened readable prefix of the name plus a hash.

The encoded form is stable, but the published name is not recoverable from it. A name that uses only letters, digits, underscores and hyphens, and avoids the reserved forms, appears as published. The RBAC Roles API is available to Claude Enterprise organizations only.